An administrator may wrap the `claude` command on `PATH` with a corporate launcher and then find Claude Code's background service and agent view sessions still running outside it. The cause is how these processes are started: Claude Code uses its binary's direct path, so no lookup of `claude` happens and the wrapper is never reached. The fix on platforms other than Windows is to tell Claude Code itself which launcher to use. Two forms do this: `CLAUDE_CODE_PROCESS_WRAPPER`, supported since v2.1.208, and the `processWrapper` settings key, supported since v2.1.210.